**Worked example: three questions about Anthropic's May 1, 2024 notice**

Dana manages a small design studio and pays for Claude Pro. She comes across Anthropic's notice about the Consumer Terms of Service changes that took effect on May 1, 2024, and she works through three questions.

**"Do these terms cover the plan I pay for?"** They do. Anthropic counts Claude Pro among its consumer services, and the Consumer Terms of Service govern that subscription. Dana therefore treats the notice as relevant to her own account.

**"Is reading the notice enough?"** Dana sees that the support article is short and describes the changes only in overview. The complete terms are in the updated Consumer Terms of Service document, and Anthropic encourages users to read that document in full. She sets aside time for the whole document rather than relying on the summary.

**"What products did the notice mention?"** It mentioned two. For someone who wanted Claude on a phone, the notice announced that Claude was available as an iOS app, and it named the Apple App Store as the place to obtain it. For a business, the notice pointed to the Claude Team plan, which it described as new and intended for companies that wanted to become more productive by collaborating with Claude.

Dana ends up with three notes. She will read the full Consumer Terms of Service for her Claude Pro subscription, look in the Apple App Store for the Claude iOS app, and look into the Team plan for her studio.